**Small app, no fancy tools. Which parts of the Claude Fable 5.1 to 5.2 migration review can I skip?**

Four of the five items apply only under a condition, so answer these about your app:

- Does your own code build the `messages` array?
- Does a router or fallback move conversations between models?
- Do you use the `computer_20251124` computer use tool anywhere other than Amazon Bedrock?
- Do you use the advisor tool with Claude Fable 5.2 as the executor?

Each "no" removes the matching item: the history edit check, the model switch check, the move to `computer_toolset_20260801`, or the advisor update. The fifth item, rerunning your evals, comes with no condition and applies to every migration. Include an effort sweep starting at `high`.